**Organization default versus plan default for Claude Science featured skills**

Featured skills that have no individual setting in the standalone Claude Science desktop app are on or off for members according to the organization-wide default. Without one, the plan default takes over. Changes to this default reach the Claude API's `GET /v1/compliance/activities` feed as an item in the `updates` of a `ClaudeOrganizationSettingsUpdated` activity. A boolean gives the organization's choice, a null `previous_value` means none had been set, and a null `current_value` means it was just removed. The item is typed `claude_science_featured_skills_default_changed`.